A team with its own naming scheme for Kubernetes Secrets can keep it when manually provisioning an MCP tunnel (research preview on Claude Platform), because Anthropic's Helm chart lets both Secret names be configured. What sits inside is not flexible. The Secret carrying the Console-issued token needs the key `tunnel-token`, and the one carrying the server certificate needs `tls.crt` and `tls.key`:

```bash
kubectl -n mcp-tunnel create secret generic mcp-tunnel-token \
  --from-literal=tunnel-token='eyJ...'
kubectl -n mcp-tunnel create secret generic mcp-tunnel-cert \
  --from-file=tls.crt=data/tls.crt \
  --from-file=tls.key=data/tls.key
```